"This is the crisis I've been waiting for—don't waste it" is the attitude recommended to a researcher whose project has hit a setback. The reaction marked as wrong is "This is a disaster that delays me". Together, these two contrasting statements define what the Adversity Response Planning skill in Anthropic's Bio-Research plugin calls the crisis mindset, listed among the skill's key concepts.